Before every session, a developer at a freight-auction marketplace pastes the same notes about reading PDF manifests into Claude's prompt. She wants to write them down once.

An Agent Skill on Claude Platform fits, and it can begin as one file, `SKILL.md`, with two parts. The top is YAML frontmatter between `---` lines, holding the `name` and `description` metadata. Below it comes a Markdown body of instructions, such as an overview and a Python quick start:

````markdown
---
name: pdf-processing
description: Extracts text and tables from PDF files. Use when working with PDF files.
---

## Overview
This guide covers essential PDF processing operations.

## Quick Start
```python
from pypdf import PdfReader
reader = PdfReader("document.pdf")
print(f"Pages: {len(reader.pages)}")
```
````

Only the metadata is pre-loaded at startup. Claude reads the body when the Skill becomes relevant, so her notes no longer have to be pasted into every prompt.